# Fetching and tracking a Zoom meeting in the Zoom plugin's webhook example

The Zoom plugin, a partner-built Claude plugin in the `anthropics/knowledge-work-plugins` repository, includes a guide called "Retrieve Meeting Details and Subscribe to Events." Its Pattern 1, REST API + Webhooks, is written as a Node.js Express server that imports `express`, `axios` and `crypto` and listens on port 3000. The server has two routes. `GET /api/meetings/:meetingId` looks up a meeting and starts tracking it, and `POST /webhooks/zoom` receives the events that Zoom pushes over HTTP. The first route does its work in three stages.

It begins by obtaining an access token. The client ID and client secret are joined with a colon, base64-encoded, and sent as Basic authentication on a POST with a null body:

```javascript
const credentials = Buffer.from(
  `${process.env.ZOOM_CLIENT_ID}:${process.env.ZOOM_CLIENT_SECRET}`
).toString('base64');

const response = await axios.post(
  `https://zoom.us/oauth/token?grant_type=account_credentials&account_id=${process.env.ZOOM_ACCOUNT_ID}`,
  null,
  { headers: { 'Authorization': `Basic ${credentials}` } }
);

return response.data.access_token;
```

That token then serves as a Bearer credential on `GET https://api.zoom.us/v2/meetings/{meetingId}`. From Zoom's reply, the route passes four fields back to its own caller: `id`, `topic`, `start_time` and `join_url`.

Before responding, the route records the meeting with `trackedMeetings.add(String(meeting.id))`. `trackedMeetings` is a JavaScript `Set` held in memory, and membership in it determines which webhook events the second route will act on. A comment in the code says to use Redis or a database for this purpose in production.